**Writing our onboarding wiki. For the Claude Console step, can I just put "go to the login page and enter your work email"? We're on Claude Models on Google Cloud (Anthropic managed).**

That instruction would leave people stuck. With Claude Models on Google Cloud (Anthropic managed), an email address can't be used to sign in to your Anthropic organization. The route runs through Google Cloud, so write the step like this: open the Claude page in the Google Cloud console and click **Open Claude Console**. Google Cloud checks the person's IAM access and then redirects the browser to `platform.claude.com`, signed in to the organization. Add a note that among the three predefined roles, only `roles/claude.admin` on the project allows this.